**Confirming the mismatch before changing anything**

Dev, a help desk lead at a publishing house, suspects that OneLogin gives Claude one address when creating a seat and another at login. He wants proof first. His company is on an Enterprise plan with SCIM provisioning; Console organizations using SCIM can run the same checks.

In the OneLogin Admin portal he makes three:

1. **SCIM email (seat provisioning):** in Applications → [Claude app] → Parameters, he finds the field mapped to the email Claude receives and notes the OneLogin value column.
2. **SAML email (single sign-on):** in the same app's SSO tab, he clicks More Actions → Edit SAML Response, or checks the SAML Attribute Statements section, and notes the email attribute's source field.
3. **A specific person:** under Users → [User], he compares Username and Email.

If Username and Email differ, mapping one for SCIM and the other for SAML causes a mismatch.